Restaurant chains license a menu-planning assistant from a small software firm, and the assistant runs on Claude. Inside the firm, engineers and analysts also prompt Claude every day, and the security lead asks why their prompts sit outside the safeguards that the restaurants receive.

The firm already offers Enterprise Frontier Safeguards (EFS), a beta program on Claude Platform, to those customers. That lets it cover employees through an internal organization, meaning a separate organization for its own staff's use of Claude. The internal organization can get EFS under the same EFS terms.

This route exists for companies that serve Claude to customers. A restaurant chain that uses Claude only for itself, with no customers of its own on Claude, follows the standard EFS setup on Claude Platform instead.